The `request-id` response header is the value to give your Anthropic representative when a 503 from the Compliance API local session endpoints recurs across runs. One case carries a condition: when the "Captured content" error involves a customer-managed encryption key, escalate only if the error continues while that key is usable. For incidents affecting the service as a whole, check status.anthropic.com.